On a Team or Enterprise plan, a member who builds a remote MCP (Model Context Protocol) server may find that colleagues can't use it in the Claude app yet. The server becomes available to members only once it has been added for the whole organization, and that step belongs to an Owner of the organization. Talking to an Owner before any building begins settles the question early.